Two calls per quote is the design a solar installer's developer sketched: Claude Sonnet 5.5 first works out the panel count in prose, and a second request turns that answer into JSON. Customers wait on the quote page while both run.

The approach works but is expensive. In testing on Claude Sonnet 5.5 reasoning tasks with JSON output, splitting the request in two, one for the answer and one for the JSON, led to high answer accuracy and JSON compliance. It came at very high cost and latency.

A single request is the alternative to try. Structured outputs, where available, make the response text JSON matching a schema. With adaptive thinking, the developer can end the system prompt with `Think the problem through before you answer.`, which at `high` effort brings accuracy close to `xhigh`. Setting `xhigh` effort instead gives the highest accuracy, with more output tokens than `high`.